**Q: If someone's hours are unknown, I gather the payroll-prep skill in Anthropic's Small Business plugin leaves out a dollar estimate instead of ballparking one. Do I have that right?**

You do. Its anomaly rules give every flag four parts: who (the person's name), when (the specific date or shift), what (both numbers where two numbers exist) and what it costs (the dollar impact, when it can be computed honestly). The rules call a flag without a name and a date noise, and say one without a dollar figure is hard to prioritize. They also hold that a flag with an invented dollar figure is worse than no flag at all. When the hours are unknown, the flag should say that the cost is unknown too.